**Keyboard drill for Claude Docs**

This exercise practices three keyboard skills in Claude Docs, whose rich-text docs open in the artifact panel. Begin with focus in a doc's text.

**Exercise 1: see the shortcuts.** Press Cmd+/ (Ctrl+/ on Windows). The doc's shortcut list opens even mid-typing, and also in a doc you can only view. Escape closes it and returns you to where you were. When focus isn't in a text box, ? alone opens the list. If your keyboard types / with Shift+7, as German, Italian, and Nordic layouts do, the combination is the numbered list shortcut instead, so press Escape to leave the text and then ?.

**Exercise 2: use the formatting toolbar.** Select some text and press Cmd+F6 (Ctrl+F6 on Windows). Move between buttons with the Left and Right arrow keys, and use one with Return or Space. The Down arrow key opens a drop-down such as text style or list type. Escape or Tab returns you to the text with your selection kept. Usual shortcuts such as Cmd+B (Ctrl+B on Windows) for bold work too, and a screen reader announces the result.

**Exercise 3: leave the text.** Tab won't do it, because it indents a list item, moves to the next table cell, or moves between title and body. Press Escape, and repeat if the first press only closed a toolbar or pop-up. Focus goes to the button for the doc's tabs (called doc tabs) at the start of the toolbar. In a doc you can only view or comment on, while the list of doc tabs is shown, focus enters that list instead. Keep pressing Escape to reach the artifact panel.